# How to fetch plugin usage for your organization with the Claude API

The Get Plugin Usage endpoint, `GET /v1/organizations/analytics/plugins`, belongs to the Claude API's beta organization analytics and reports plugin installs and invocations across Claude Code, Cowork, and Chat and Cowork unified (Cowork's features inside claude.ai chat).

**Step 1: send the request.** Use an API key that has the `read:analytics` scope and pass it as a bearer token:

```bash
curl https://api.anthropic.com/v1/organizations/analytics/plugins \
    -H 'anthropic-version: 2026-10-21' \
    -H "Authorization: Bearer $ANTHROPIC_API_KEY"
```

The `anthropic-version` header is optional on this endpoint.

**Step 2: read the envelope.** The response has two top-level fields. `data` is an array of `BetaAnalyticsPluginActivity` rows, and `next_page` is an opaque cursor. Send a non-null cursor back in the `page` query parameter to get more rows, and stop when `next_page` is null.

**Step 3: identify each plugin.** `plugin_name` gives the plugin's name. `qualified_plugin_name` adds the marketplace, as in `serena@claude-plugins-official`, and it is null when that isn't known.

**Step 4: read the activity.** `invocation_count` tells you how many times the plugin was invoked on the requested day. To see how that use spreads over sessions, open the two nested objects, `claude_code_metrics` and `cowork_metrics`. Each holds `distinct_session_plugin_used_count`, the number of distinct Claude Code or Cowork sessions in which the plugin was invoked. Allow for null there, because aggregated rows return null when a distinct count cannot be computed.